**Double-tap Option collides with another tool**

*I already have a utility on my Mac bound to a double press of Option, and Claude Desktop wants the same keys. Can I remap Claude's side?*

Yes. Double-tap Option is only the default for the quick access shortcut, the key combination that opens quick entry, Claude Desktop's macOS feature for messaging Claude from any app. You have two alternatives: the preset Option + Space, or a custom keyboard shortcut that you create. To switch, open Claude Desktop, go to **Settings > Desktop app** (**Settings > System**, under **This computer**, in the older Settings layout), and make your choice next to **Quick access shortcut**. If Option + Space is also taken, define a custom combination that none of your other applications use.